**Q: Once I've done the setup interview for the IP Counsel Plugin in claude-for-legal, is my profile frozen at whatever I said that day?**

No. In the IP Counsel Plugin (`ip-legal`) from Anthropic's claude-for-legal repository, the practice profile is not static and improves as you use the plugin. The profile is the plain-English document about your practice that the first-run interview writes, and it is stored here:

```
~/.claude/plugins/config/claude-for-legal/ip-legal/CLAUDE.md
```

The plugin's skills point out where it needs work. When an output relied on a default that you should tune, the skill tells you so. Each of those notices shows you a place where the profile can be brought closer to how your practice operates.